**`call.result` or `error_result()` for an unfinished job? Rust SDK, Claude Messages API.**

Use `call.result`, then chain the status onto it:

```rust
call.result("Started the build. It is still running.")
    .status(ToolResultBlockParamStatus::Running)
```

This is the running result of async tools: the immediate answer to a slow tool call, which lets Claude go on while your application finishes the work and later sends another `tool_result` for the same call. `error_result()` is the wrong starting point because it sets `is_error`, and a `tool_result` block can't hold both `is_error` and `status`. Adding `.status(...)` on top of it would produce exactly that disallowed pair. Async tools also require the wait tool, `WaitTool20261101`, to be declared in `tools`.